Boris Cherny is Head of Claude Code at Anthropic. The page for Anthropic's on-demand webinar "Claude Code for Service Delivery" lists him by that title among its featured speakers and also describes him in two further ways. Its invitation calls him "the inventor of Claude Code", and its mention of the Q&A time refers to him as "the founder of Claude Code".